**I'm fairly new to Zoom's Video SDK for Unity, and a teammate told me the Zoom plugin for Claude only flags the audio and video helpers as worth studying. Is that the whole list?**

No, audio/video helper wrappers are only one of four items. The Unity Reference Map, a file in the Video SDK skill of the partner-built Zoom plugin for Claude (anthropics/knowledge-work-plugins repository), names these API areas to focus on:

- Core SDK wrapper classes
- Session context/init params, meaning initialization parameters
- Audio/video helper wrappers
- Delegate/event interfaces for participant and media state

Your teammate's item comes third on that list. The map also directs attention to the core wrapper classes, to session context and initialization parameters, and to the delegate and event interfaces covering participant state and media state.